**Route or no route: choosing the OAuth path for a tunnel connector**

Ask two questions before adding a connector for an MCP server on a Claude Enterprise MCP tunnel whose OAuth authorization server is within your network or rejects Anthropic through its source-IP allowlist. Does the tunnel have a route to the authorization server? Is split metadata published? Two combinations rule out the standard connector steps:

| Situation | What to do instead |
| --- | --- |
| No route | Set up OAuth sign-in through the tunnel |
| A route, no split metadata | Set the Tunnel OAuth configuration |